"The AI Investment Firm," a guide from Anthropic, lists where to start with Claude and which processes are distinctive for nine kinds of firm. They are fundamental long/short and multi-manager; quantitative and systematic; market making and high-frequency trading; digital assets; event contracts; private equity; private credit; venture and growth; and wealth management and financial advisors. Each strategy gets its own recommendations.